A developer of a travel-planning agent has been deleting old flight-search output by hand. Two questions keep coming up in code review: which results should go first, and how Claude can tell that something used to be there.

The Claude API's tool result clearing strategy settles both. It is part of context editing (beta, header `context-management-2025-06-27`) and is requested with the type `clear_tool_uses_20250919`. Once the context passes the configured threshold and the strategy activates, the API automatically clears the oldest tool results in chronological order. For the travel agent, the earliest flight searches are cleared before the later ones.

Each cleared result is replaced with placeholder text that tells Claude it was removed. The developer doesn't write that marker. The API makes the edit before the prompt reaches Claude, while the application retains its full, unmodified history.